`page.mediabox` in pypdf exposes four edges, `left`, `bottom`, `right` and `top`, each measured in points, and setting them crops the page. The pdf skill's REFERENCE.md in Anthropic's anthropics/skills repository reads the first page of `input.pdf`, assigns 50, 50, 550 and 750 to those edges, adds the page to a `PdfWriter` with `add_page`, and writes the result to a new file called `cropped.pdf`.

```python
from pypdf import PdfWriter, PdfReader

reader = PdfReader("input.pdf")
writer = PdfWriter()

page = reader.pages[0]
page.mediabox.left = 50
page.mediabox.bottom = 50
page.mediabox.right = 550
page.mediabox.top = 750

writer.add_page(page)
with open("cropped.pdf", "wb") as output:
    writer.write(output)
```